**Where version, beta and workspace values go when creating a Managed Agents session**

A request that creates a Claude Managed Agents session carries version, beta and workspace values in headers rather than in the body. A workspace ID is sent as a string in `anthropic-workspace-id`, beta values are sent as an array in `anthropic-beta`, and a version string is sent in `anthropic-version`. All three are marked optional on the beta endpoint `POST /v1/sessions`, known as Create Session.